**Q: To limit a Claude Managed Agents session to fifty dollars, I enter 50 as the budget, yes?**

That would cap it at fifty cents. The budget amount is in cents: "500" is $5, so fifty dollars is "5000".

Session budgets arrived in Claude Managed Agents on August 7, 2026. A budget is a hard cap on the session's spend, and the spend is priced at public list rates. When a session reaches the cap, it starts no new model requests and pauses with the `budget_reached` stop reason. If you enter "50" by mistake, you can expect an early pause, and it is recoverable: changing the budget or removing it resumes the session.